On Download Plugin Version Archive, in Anthropic's Plugins API for Claude Enterprise, `organization_id` opens other organizations only to a `read:org_audit` or `read:compliance_org_data` key created for all of a parent's linked organizations. Every other key may put only its own organization's ID in that query parameter, and naming a different organization returns a 404. The parameter is normally optional, but a key that has no organization of its own must pass it on every request.